A research computing administrator is preparing a workstation for a protein design group and needs to know what must be installed before their new validation workflow can run. For the binder-gauntlet skill in Anthropic's anthropics/life-sciences repository, the answer is short, because it is a method-only skill that uses no network access and makes no model calls. Its Part B, the developability profile of each designed binder, has sequence checks that run with a bundled python3 script needing only the standard library. The structure-based checks rely on whatever the session already has: the installed structure predictors and python structure libraries such as biopython, freesasa and DSSP. The administrator therefore needs python3 for the sequence checks, and the predictors and libraries on the machine are the ones the structure-based checks will use.